Preserved thinking's prefix check accepts the normal traffic of async tools on the Claude API: running results (the immediate `status: "running"` answer to a slow call) and late results both pass. Certain edits can fail it, including these:

- adding the wait tool entry, or editing it;
- editing a result that comes before a response with a thinking block;
- after a compaction summary, dropping or editing a call that was still running at that point, or that call's latest result before it.

What happens after a failed check depends on the model.